A message box in Claude that lets you pick either **Chat** or **Cowork** tells you something before you test an MCP App: the account lacks the version of Claude that merges those two. That matters to developers who register app tools, which are tools inside an MCP App's rendered UI that Claude calls to change what's on screen. Such tools are tested on the web in a conversation where chat and Cowork are combined, known as the unified Claude experience. Even so, app tools aren't available in every organization or conversation.